# A conversation about opaque cursors

Two engineers are building a client for the Claude Compliance API.

**Priya:** I have the ID of the last chat we stored. Can I turn it into an `after_id`?

**Tomás:** Don't build cursors from object IDs. Treat them as opaque strings: copy `first_id` or `last_id` from the previous page, and quit once `has_more` is `false`.

**Priya:** And I pass `after_id` for projects and users too?

**Tomás:** Those use a `page` token. So do organizations, roles, role permissions, groups, group members, project attachments, local and remote sessions, and session messages. It's equally opaque, and a malformed one returns a 400 `invalid_request_error` whose wording depends on the endpoint.

**Priya:** Yesterday I saw `The page parameter is not a valid cursor for this request.` I was listing local sessions, the ones that run on users' machines.

**Tomás:** The local session list and the local messages endpoint both send that for any `page` they can't decode. Did the token change after you saved it?

**Priya:** My database column cut off the end.

**Tomás:** Truncating or altering it is enough. You'd see the same body with a token from another endpoint, or one issued under a different parent organization. Send the unmodified `next_page` value to the endpoint and session it came from.

**Priya:** I planned to keep a single cursor variable while looping over several sessions.

**Tomás:** That breaks on `GET /v1/compliance/apps/sessions/local/{session_id}/messages`. There a cursor is tied to its session and its `order`. Carry it to another session, or change the sort order, and that same 400 comes back. Keep one cursor for each session and order.